**The `claudeOrganization/invoke` URL for telemetry updates on Google Cloud**

`claudeOrganization/invoke` is the segment of the Google Cloud (Anthropic managed) URL after which the ordinary Claude API path begins. For Update a Telemetry Destination, the host is `claude.googleapis.com`, the project comes from `$ANTHROPIC_GOOGLE_CLOUD_PROJECT`, and the location is `global`:

```
https://claude.googleapis.com/v1/projects/$ANTHROPIC_GOOGLE_CLOUD_PROJECT/locations/global/claudeOrganization/invoke/v1/organizations/telemetry_destinations/$DESTINATION_ID
```

A POST to this URL changes the destination identified by `$DESTINATION_ID`, an ID of the form `tdst_...`.